**`daemon=True` on approval threads**

`daemon=True` marks a Python thread that doesn't hold up program exit. A client for a Claude Managed Agents session with async tools, where the agent continues while calls run, sets it on approval threads only. Threads that execute tools stay non-daemon. As a result, a tool in progress finishes before the program ends, and an approval that nobody answered doesn't block the exit.

```python
threading.Thread(target=confirm, args=(event,), daemon=True).start()  # asks for approval
threading.Thread(target=run, args=(event,)).start()                   # runs the tool
```